When a new regulation arrives, a privacy team needs it compared with current policy and practice and turned into a remediation plan, which is the job of `/privacy-legal:reg-gap-analysis [regulation]`. When practice may have drifted away from written policy, a weekly sweep crawls outputs and drafts updated policy language, and a proposed new practice can also be queried directly; `/privacy-legal:policy-monitor` handles both. Both commands belong to the `privacy-legal` plugin in Claude for Legal.